**Q: I already have a trained scANVI reference model, and a new dataset just arrived. Do I have to train everything again from zero to annotate it?**

No. The label transfer reference in the scvi-tools skill, part of the bio-research plugin in Anthropic's knowledge-work-plugins GitHub repository, covers this case with scArches. It lists three workflow options for reference mapping, which means predicting cell types in unannotated query data from an annotated reference. The first is training scANVI on the reference, the second is loading a pre-trained model, and the third is scArches. The scArches option is meant for incremental updates: it extends an existing scANVI reference model with the query data, preserves the reference, and avoids retraining from scratch.